A nightly export job for an e-commerce product-description generator walks through many pages of token history. Occasionally it fails partway with HTTP 410, and retrying the same page doesn't help.

In Claude Platform's Usage and Cost Analytics API (beta; `GET /v1/organizations/analytics/usage` and `GET /v1/organizations/analytics/cost`), a 410 means the paging cursor expired when the data refreshed. The cursor is the `next_page` value that a curl caller sends back as `page`. The remedy is to start again from the first page.

SDK users need the same handling. The SDKs fetch further pages for you, but an SDK iterator can hit the 410 just as curl can. The export job should treat that status as a signal to drop the rows collected so far, to avoid counting them twice, and rerun the query from the beginning without a `page` parameter.